**Permissions for running Claude through IAM Identity Center in Claude Desktop on 3P**

Users who sign in to AWS inside Claude Desktop on 3P (Claude Desktop on third-party inference) need an IAM Identity Center permission set that allows them to run Claude in the account given by `inferenceBedrockSsoAccountId`. The required permissions depend on the service:

- Claude Platform on AWS: `aws-external-anthropic:CreateInference`, `sts:GetWebIdentityToken`, `sts:TagGetWebIdentityToken`
- Bedrock: `bedrock:InvokeModel*`

None of this setup is read for Amazon Bedrock Mantle, where the SSO keys are ignored. From version 1.6259.0, the name of that permission set is supplied as a string in `inferenceBedrockSsoRoleName`.